More than 200 Jamf employees joined a waitlist within days, and the first 1,000 licenses were all assigned inside four weeks. When Anthropic published its customer story, the Apple device management company was already beyond the 60% organization-wide active usage it had set as a 2026 goal, and it was in the process of growing to 2,000 licenses. The product whose supply fell short of this demand was Claude Enterprise.